A real-estate analytics team runs its agent's commands in a container on its own servers. To stop that container from reaching anything except one listings API, a developer plans to copy the allow-list from the team's older Anthropic-hosted setup.

That copy would restrict nothing. In Claude Managed Agents, the `networking` block, with its `unrestricted` and `limited` policies and `allowed_hosts`, does not apply to an environment created with `config: {type: "self_hosted"}`. In a self-hosted environment, `bash`, file operations and code execute in a container the team controls, so the team also controls egress and has to set the restriction in its own infrastructure.

The `web_search` and `web_fetch` tools run on Anthropic's servers, and self-hosted environments do not limit them either. If the job has no use for the web, the developer sets `enabled: false` on each tool's `configs` entry in the agent toolset.